**A terminal check with nothing installed**

Noor has just joined a recipe-app startup and has an API key in the environment variable `ANTHROPIC_API_KEY`. Before setting up any project, she wants to see from her terminal what the Claude API says about the model the team uses.

One curl command to the Get a Model endpoint of the Claude Models API, `GET /v1/models/{model_id}`, does it:

```bash
curl https://api.anthropic.com/v1/models/$MODEL_ID \
    -H 'anthropic-version: 2026-10-21' \
    -H "Authorization: Bearer $ANTHROPIC_API_KEY"
```

The host is `api.anthropic.com`. `$MODEL_ID` holds a model identifier, such as `claude-opus-5-5`, or an alias. The first header sets `anthropic-version` to `2026-10-21`, and the second sends her key as a bearer token in the `Authorization` header. A 200 response contains a `ModelInfo` object in JSON. Claude Platform on AWS and Google Cloud (Anthropic managed) use different hosts and authentication.